A developer asks Claude Code to refactor some code, Claude finishes, and checks begin with no further prompt. What set them off was a match between the completed change and a description written in a skill's `SKILL.md` file. The checks follow the same steps each time they are triggered. This self-starting, repeatable review of finished work is how a verification skill behaves.